A text adventure game resends its growing story history to Claude on every turn. To cache that history, the developer wrote a helper that removes the cache marker from an old message and attaches it to a newer one, and the helper keeps breaking.

Automatic caching for the Messages API does that job. It launched on February 19, 2026 on the Claude API and Microsoft Foundry. The developer adds a single `cache_control` field to the request body itself. The system then caches the last cacheable block and moves the cache point forward as the conversation grows. A breakpoint is a marker that sets where caching applies, and none has to be managed by hand, so the helper can go. Block-level cache control, placed on individual blocks, still works alongside automatic caching if the game later needs fine-grained optimization.